A federation profile, unlike flags or environment variables, lets consecutive `ant` CLI commands on Claude Platform share a cached access token. The CLI can also take its Workload Identity Federation settings from the federation environment variables or from `--federation-rule`, `--organization-id`, `--service-account-id` and `--identity-token-file`, but then each command exchanges the identity token again. By default Anthropic accepts a token with a `jti` claim only once. GitHub Actions tokens have that claim, so a second command presenting the same token is rejected.